**Does the filesync image need its own registry, tag, or platform?**

*Adding it to the CI job that builds our other self-hosted Claude Managed Agents images for Kubernetes.*

No. Set `$REGISTRY`, `$TAG`, and `$PLATFORM` as you did for the other images. `cma-filesync` is the image for the container that copies files in and out of sandbox pods, part of the Files API preview. Build and push it from the top directory of the archive for the release you're running:

```bash
docker buildx build --platform "$PLATFORM" -f kubernetes/filesync/Dockerfile -t "$REGISTRY/cma-filesync:$TAG" --push .
```

Make the CI job repeat this from the new archive at each upgrade, because sandbox pods can't start without the image.